**First lines of a notebook for screening comments**

Aiko, a graduate student, runs a public blog for her astronomy department and wants to try automatic screening of reader comments. She has a blank Python notebook open and does not know what has to be installed or imported first.

The Claude Cookbook recipe "Building a moderation filter with Claude" (published March 3, 2024) begins with a short setup for Anthropic's Python SDK. One command installs the `anthropic` package:

```
%pip install anthropic
```

The next lines import the `Anthropic` class, create the client that sends requests to the Claude API, and store the model ID in a constant:

```python
from anthropic import Anthropic

client = Anthropic()
MODEL_NAME = "claude-haiku-5-5"
```

With this in place, Aiko can write a prompt that describes which comments to allow and which to block. The recipe's later requests use the same `client` and pass `MODEL_NAME`, so each one goes to `claude-haiku-5-5`.